**"Linked" is not "billing active"**

"Linked" is the state to report to a customer after the code exchange in Linked billing, the beta feature that bills Claude API requests to a customer's Claude organization. The code exchange is the step where the app's back end trades the authorization code for a connection ID and OAuth tokens. A product should not announce that billing is active at this point. An organization can link before Anthropic is able to bill it, for example before it has billing set up.